**Knowing when a Claude batch is finished**

A developer who submits a group of Messages requests to Claude's Message Batches API gets no immediate answers, so the application needs a signal that results can be collected. That signal comes when every request in the batch has finished processing: the batch moves from its starting stage, `in_progress`, to `ended`. Both values are read from the Message Batch's `processing_status` field.